Reviewing a teammate's code, Farid notices that their Model Context Protocol (MCP) authorization server downloads any address a client supplies as its ID, with no checks. The machine can also reach a private administration endpoint.

This is server-side request forgery (SSRF): a malicious client makes the server send non-metadata requests on its behalf. It is a known risk of OAuth Client ID Metadata Documents, because the server fetches a URL given by an unknown client. SEP-991, the MCP proposal created 2025-07-07, names four protections:

- validate URLs
- limit the response size
- time out requests
- rate limit outbound requests

Validation happens before the fetch begins and covers both the URL and the IP addresses it resolves to. SEP-991's list of protections gives no numeric limits, so Farid's team picks its own size cap, timeout and rate.